**Code review: two diagnostics for an unmanaged agent run (Python)**

Both fragments under review follow the Claude Cookbook's context engineering notebook (March 20, 2026) and analyze a finished agent run that used no context management.

```python
import json

def result_bucket(block: dict) -> str:
    body = block.get("content", "")
    body = body if isinstance(body, str) else json.dumps(body)
    return "File-read results" if len(body) > 5000 else "Other tool results"

# (turn, context tokens) from the notebook's baseline run
token_trajectory = [(1, 1_058), (2, 166_043), (3, 168_242), (4, 332_821), (5, 335_279)]
cross_turn = next((t for t, tok in token_trajectory if tok > 200_000), None)
```

**Comment on `result_bucket`.** The function receives a `tool_result` block, and serializing non-string bodies with `json.dumps` before calling `len` is correct, because the threshold is a character count. Please label the rule as a heuristic: anything longer than 5,000 characters is assumed to be a file read, whichever tool produced it, and shorter bodies go to other tool results.

**Comment on `cross_turn`.** Reusing the recorded trajectory avoids a second agent run. The value here is 4, so a 200K model would have completed three turns. Earlier Claude models cap at 200K tokens, and the API rejects the next request once context goes over that limit, which leaves an unmanaged agent stopped before its task is done. Keep the `None` default, and handle it by reporting that the run never exceeded 200K.

**Comment on the report text.** State both outcomes, since the same run fails differently by window size. At 200K it tracks the identical trajectory up to the crossing and then hard-stops. At 1M, the window of Claude Sonnet 4.6 and Claude Opus 4.6, it completes, but with context rot (weaker recall of buried details as the window fills) and prefill latency that grows with context length.